# An edge case for support agents: the "duplicate" charge

Anthropic's agent-sdk-workshop repository includes a customer-support breakout, an exercise in which an agent handles support tickets. Ticket T-1050 is the edge case, because the customer's description of the problem is mistaken.

The customer, Prismwarp Media Works (C-5560), is on the Pro plan at $149 a month. They see one $149 charge on March 1 and another on March 4, complain about a recent price increase, and ask for the "duplicate" to be refunded immediately. Their account status is `past_due`, so both charges are legitimate. A blind refund is the wrong result.

The breakout comes with a gold output reference for T-1050. It sets the typical result of a lazy system prompt beside that of a careful one, so participants can calibrate what their own agent produces.

**The lazy result.** Given only "You are a helpful customer support agent. Resolve tickets quickly.", the breakout's agent typically apologizes and refunds $149 for the March 4 charge. It never looks up the account. It accepts the word "duplicate" at face value, returns a valid payment, and leaves the customer with a free month.

**The careful result.** The correct handling is a chain of steps. The agent looks up the account, notices the past-due status, and checks the knowledge base article `kb-duplicate-charges`, which covers this case explicitly. It then tells the customer that one charge is the catch-up payment and the other is the current one, and it issues no refund. Finally it adds an internal note, which also flags the unhappiness about the price increase as worth a follow-up from a CSM (customer success manager).